# Questions about sign-in and user interaction in Claude connectors

A connector is how people using Claude see an MCP (Model Context Protocol) server. These answers are for developers of remote servers who want to know when their users are asked to do something.

**Which versions of the MCP authorization specification does Claude follow?**
For OAuth, Claude follows the versions dated 2025-03-26, 2025-06-18, and 2025-11-25.

**What happens when a user's OAuth access token expires?**
Claude refreshes the token. The server has a part in this as well, because its token endpoint has to satisfy Claude's token refresh requirements.

**Can a company connect its employees without showing each one a consent screen?**
Yes, if the server supports Enterprise Managed Auth. That flow provides auto-connect, through which the organization connects its users to the connector and no consent screen appears.

**Can a tool ask the user something while it is running?**
On MCP specification version 2026-07-28, it can. The feature is called MCP elicitation, and it lets the server ask the person for input during a tool call. The request takes the shape of either a form or a link. Elicitation has limits in Claude, and developers should confirm where Claude shows these requests before designing around them.

**Is 2026-07-28 one of the authorization versions?**
The authorization specifications listed for Claude's OAuth client are the three from 2025 named above. Version 2026-07-28 is the specification version tied to elicitation, so check the two requirements separately.